**Notes for hackathon mentors: Claude API sign-in snags**

Participants authenticate from their laptops with `ant auth login`, a command of the `ant` CLI that stores a Claude API access token locally. Expect these situations at the tables.

*The Go user.* Someone installed the CLI with `go install` and can't run it. The binary sits in `$(go env GOPATH)/bin`, which may not be on their `PATH`. Have them run:

```bash
export PATH="$PATH:$(go env GOPATH)/bin"
```

*The Windows user.* Point them to Windows Subsystem for Linux (WSL), where this command installs the CLI:

```bash
curl -fsSL https://platform.claude.com/install/ant.sh | sh
```

Ask where their program will run. After a sign-in inside WSL, the code belongs in WSL too, so that it finds that sign-in.

*The person with two organizations.* Their first login shows an organization choice and then a workspace choice. Teammates in a single organization go straight to the workspace. Anyone who needs a different workspace or organization afterward can use the CLI's authentication options for switching.

*The machine without a browser.* The login normally opens a browser, but the CLI's authentication options also cover signing in on a computer that has none.

*The person asking where to paste the token.* With a Claude SDK there is nothing to paste. A client created with no arguments uses the saved token, and Java developers get the same result from `fromEnv()`. If calls seem to ignore the sign-in, check for `ANTHROPIC_API_KEY`, which the SDK uses instead whenever it is set.